# Troubleshooting: the reviewer recalls fewer findings each cycle

**Applies to:** `scheduled_review.py`, the Python Claude Agent SDK script from the Claude Cookbook's scheduled repository reviewer.

**Symptom.** The `recalled_findings` count on the `RESUME-LINK` log line falls over several cycles. No failure marker appears, because a gradually collapsing count prints none.

**Background.** Every follow-up run resumes the previous session and echoes that run's findings in its reply. The echo proves continuity: when a resume breaks, the log shows it at once. `recalled_findings` counts what the follow-up recalled, and an outright break prints `RESUME-LINK-BROKEN`.

**Cause.** A long-lived session accumulates context by design. The same context raises cost and can anchor the reviewer on conclusions it reached earlier. A drop in `recalled_findings` is the operational signal that the session has degraded and needs a reset.

**Fix.** Delete the session file that the script keeps beside itself in the service directory:

```bash
rm /srv/reviewer/.last_review_session
```

The next run reviews cold, rebuilds the baseline and, on success, prints `REVIEW-RUN-COMPLETE: cold`.

**Prevention.** Reset on a regular schedule. Delete the file weekly, or whenever the repository changes shape. Put a threshold on `recalled_findings` in your own alerting so that a slow decline gets noticed.

**Removing the reviewer's state entirely.** A full cleanup has two parts. Delete `.last_review_session` from the service directory, then remove the session transcripts, which the SDK writes under `~/.claude/projects/` (or under `projects/` in `CLAUDE_CONFIG_DIR` when that variable is set), by deleting the matching project folder there.